# When the URL is the suspect: path mistakes on Claude platforms

A wrong path can surface under different statuses depending on which system examines the request first.

On the Claude API, a 404 `not_found_error` states that the requested resource was not found. The endpoint path and the resource IDs within the request URL are the two items to verify.

Claude Models on Google Cloud (Anthropic managed) adds a layer, because Google Cloud checks every request before passing it to Anthropic. A route that Google Cloud doesn't offer produces a 403 saying `Permission 'UNKNOWN' denied`. The wording suggests missing access, but no IAM role (a set of permissions granted in Google Cloud) can fix it, and the request's path is what needs review. For other 403s on that platform, confirm that `claude.googleapis.com` is enabled on the project and that the caller's IAM role allows the request.

Compare this with the general meaning of 403 `permission_error`: the API key lacks permission for the specified resource, and the organization's access and workspace settings in the Claude Console are where to check. Claude Code and the Claude Agent SDK can also hit a 403 by continuing a conversation from another organization, which has nothing to do with a path.

If the error type is `invalid_request_error`, attention moves to the request itself. With status 400 it can indicate an issue with format or content. The API might use the same type for other 4XX statuses that have no dedicated type, so record the status and the message along with the type.